# Worked example: a per-session S3 skills folder on Amazon Bedrock

A team using Claude Managed Agents on Amazon Bedrock wants each session to load skills from an S3 folder named after that session. It adds an `s3_mount` entry, which mounts an S3 folder read-only in the session's sandbox, to the body of the beta Create Agent request:

```json
{
  "skills": [
    {
      "type": "s3_mount",
      "s3_uri": "s3://example-skills/sessions/{session_id}/",
      "region": "us-east-1",
      "mount_path": "/mnt/session-skills"
    }
  ]
}
```

**The URI.** The form is `s3://bucket/folder/`, with at least one folder name. Here the second folder name is the template variable `{session_id}`. The team sends those characters exactly as written, and the service substitutes each session's own ID when that session is created. The limit of 1024 characters counts the filled-in ID. `example-skills` has to be the name of a general purpose bucket, not an access point alias.

**The mount point.** `/mnt/session-skills` qualifies: it lies under `/mnt/`, uses only permitted characters (letters, digits, `.`, `_`, `-`, `/`), has no empty, "." or ".." segment, and does not end in `/`. It is far below the caps of 255 characters per segment and 1024 overall. `/mnt/workspace/skills` or `/mnt/memory/skills` would not qualify.

**The environment.** Each session's `environment_id` must point to an AgentCore Runtime on platform version V2, or to an endpoint of one, whose image can mount S3 folders. Without that, session creation returns a 400 error or every sandbox start ends in `s3_mount_error`.

**Access.** The account needs S3 folders and files turned on, and the session's agent needs the `read` tool enabled. List and read permission goes to the sandbox's execution role. The agent's `execution_identity` is another role: the one a session can take if its create-session request names none.